**Q: A colleague mentioned something called Open Targets in Claude. What is it actually for?**

The Open Targets connector links Claude to the Open Targets Platform, a resource for identifying potential therapeutic drug targets and prioritizing them according to their associations with diseases. Once it is connected, you can ask Claude about targets and diseases in plain language and have it draw on the Platform's data. It helps you do three jobs more quickly: exploring the data that supports a target, prioritizing drug targets, and assessing disease associations. A typical first question would be "What are the top five targets associated with Alzheimer disease?"